Reviewing a colleague's pull request, Amara finds no JSON Schema anywhere, only a Python class, and wonders whether the rules in it ever reach Claude.

```python
class StampRequest(BaseModel):
    model_config = {"extra": "forbid"}
    pe_license_number: str | None = Field(pattern=r"^PE-\d{5}$")
```

They do when the tool's `input_schema` is `StampRequest.model_json_schema()`. For strict tool use in the Claude Messages API (`strict: true`, which holds Claude's input to the schema), the Pydantic class generates a schema containing this:

```json
{
  "additionalProperties": false,
  "properties": {
    "pe_license_number": {
      "anyOf": [
        {"pattern": "^PE-\\d{5}$", "type": "string"},
        {"type": "null"}
      ],
      "title": "Pe License Number"
    }
  }
}
```

`"extra": "forbid"` becomes `"additionalProperties": false`, which strict tool use requires on every object. `str | None` becomes `anyOf`, so the license number is either a string matching the pattern or null. As of October 2026, one request can hold at most 16 parameters using `anyOf` or a type array across its strict tools.